Studytote is a plugin for Claude that appears in the Claude plugin marketplace on claude.com. Its listing describes it as covering homework, assignments and exams taken from a learner's own courses, along with flashcards, quizzes, exam prep and study plans. The listing also sets the audience: the plugin is meant for university and adult learners aged 18+.